Urban heat is a sprawling subject, and a city planning intern worries that an automated assistant will either miss half of it or cover the same ground three times. She is trying the research agent from Anthropic's claude-agent-sdk-demos repository on GitHub, through its `/research` slash command.

The command addresses her worry in its first step, called Break Down the Topic. It tells Claude to "Identify 2-4 key subtopics or angles to investigate" and to "Ensure comprehensive coverage without redundancy." So before any searching starts, Claude is instructed to divide the subject into at least two and at most four parts that together cover it and do not overlap. Those subtopics then matter for the next step, where Claude spawns researcher subagents, helper agents that search the web, for each one.